**Q: If custom-connector hooks up a new system, my understanding is that the other Claude for Manufacturing skills keep working without edits. Correct?**

Correct, that is the design. Whatever system the `custom-connector` skill reaches, and whichever access tier it uses, it maps the data onto the consolidated dataset schema that comes from the plugin's `data-consolidate` skill. That schema is the shape of the plant's one joined dataset, and the mapping target is the file `shared/contracts/consolidated-dataset.md`, which the skill references as `../../shared/contracts/consolidated-dataset.md`. Because new data arrives in that existing shape, no downstream skill has to change.